**An earlier mod replaced your drawing above the prompt (Claude Code before v2.1.323)**

On Claude Code releases older than v2.1.323, mods did not get separate rows in the band above the prompt; they contributed to a single drawing. A later mod's drawing was lost whenever a mod running ahead of it returned a tree that left out what the rest of the chain drew. Either update Claude Code, or have that earlier mod keep the later drawings by making the result of `await next(e)` one of the children of a `Box` in its own tree, while keeping that tree valid.